Anthropic's alternative Haiku prompt and Opus checkpoint prompt for the beta advisor tool share an instruction about design, architecture and risk questions where no file is touched. If the executor model's response would be analysis or a recommendation with no other tool calls, it should call the advisor model first, since that judgment is where a second opinion is highest-value. The Opus version adds an explicit exemption for simple factual lookups and arithmetic.